# The life of a CLAUDE.md file, stage by stage

CLAUDE.md is the file that supplies Claude Code with persistent context about a project. The advice in Anthropic's November 25, 2025 guide, "Using CLAUDE.md files," can be arranged along the life of such a file.

**The first version.** The guide recommends beginning with basic project structure and build documentation. It advises against drafting a comprehensive file at the outset, since CLAUDE.md enters Claude Code's context every time and should therefore be concise.

**As friction appears.** Expansion follows actual friction points in the workflow. The guide describes the effect of the file as turning Claude Code from a general-purpose assistant into a tool configured specifically for one codebase.

**When the information grows.** To keep the file concise, one option is to split the information into separate markdown files, with references to them inside CLAUDE.md.

**When the same prompt keeps being typed.** A custom slash command, which is a prompt saved as a markdown file in `.claude/commands/`, handles repetition. Users can have Claude write it with a request such as "Create a custom slash command called /performance-optimization that analyzes code for database query issues, algorithm efficiency, memory management, and caching opportunities." The guide says that Claude then saves the file as `.claude/commands/performance-optimization.md` and that the command is available immediately, with no manual authoring needed.

**From then on.** Customization has no finishing date in the guide's view. It is to be treated as an ongoing practice rather than a one-time setup task, because projects change, teams learn better patterns, and new tools enter the workflow. A well-maintained CLAUDE.md, the guide says, evolves along with the codebase.